An empty **Tenant ID**, exactly one **Authorization server** entry, a **Client ID** from an OAuth client registered at the connector's service, and a **Scope** containing one or more scopes of that service's API: a managed MCP server entry must satisfy all four when users are to be signed in by the organization's identity provider with no click. Otherwise Claude Desktop won't load it. The switch with these requirements is **Auto-connect with your identity provider** (`oauth.enterpriseManaged`), in version 20.10192.0 or later.